Claude for Microsoft 365, Anthropic's product for Excel, PowerPoint, Word, and Outlook, offers two ways to get access. Users can sign in with a Claude account, or they can connect through their existing cloud provider. The cloud route uses Microsoft Foundry, Amazon Bedrock, or Gemini Enterprise Agent Platform credentials. Anthropic says the product works within an organization's existing compliance framework.